**New here. Where in the UI do I see what my Compliance API key is allowed to do, and where would I delete it?**

That depends on the key type, because the two live in different products.

For a Compliance Access Key (`sk-ant-api01-...`), go to claude.ai, choose **API** under **Organization settings** to reach the API settings page, and find the **Keys** section. Its **Scopes** column shows the permissions on each key, and you delete keys in that same section.

For a Console Admin API key (`sk-ant-admin01-...`), use the Admin keys page in the Claude Console at `platform.claude.com/keys/admin-keys`. Keys are listed and deleted there. These keys have no selectable scopes; their Compliance API access is determined by when they were created.